Surname, false connection and prohibited matter are three bars in the knockout table of the ip-legal `/clearance` skill, a trademark triage in Anthropic's claude-for-legal repository. The table says to flag the surname bar when a mark reads as someone's last name to the relevant consumer. False connection covers a false suggestion of connection with a person, institution or national symbol, and is flagged when the mark invokes a specific identifiable person or institution. Prohibited matter is flagged when the mark contains a flag, coat of arms, insignia or another specifically prohibited element.